A brainstorming tool for marketing agencies lets users ask Claude for anything, and the vendor offers Enterprise Frontier Safeguards (EFS) to its clients. A small agency signs up and turns out not to be eligible. The sales lead assumes the deal has to be turned down.

The agency can still be a customer. The tool is a promptable offering, since its end customers (the vendor's own customers) write open-ended instructions and get open-ended output. In a promptable offering, each end customer must be eligible when first served with EFS, and the same holds for zero data retention (ZDR) on the models where it applies. That rule governs who gets EFS or ZDR.

End customers who aren't eligible can be served with standard data retention and human review. The vendor onboards the small agency on those terms.